**Q: So once the close-month skill finishes, it emails the packet to my accountant automatically, same as it saves my copy?**

No, those two actions are treated differently. In the close-month skill of Anthropic's small-business plugin, saving the close packet to the owner's own drive is automatic. Sending it to an accountant, or to anyone else, is not. For that, the skill tells Claude to draft the message, show it to you, and wait. The rule appears again in the skill's list of prohibitions: "Do not send the packet to an accountant without approval." This gate sits in Step 3, where `report-builder` packages and delivers the close.